A sales trainer has been asked by LinkedIn automation tools to paste in a browser cookie or to run software on her own machine, and she wants neither. Before connecting anything to Claude, she checks how it reaches her account.

Taplio answers this directly for its Claude plugin. The company states that the plugin runs on the user's own Taplio account, connected to their LinkedIn, and adds: "It is not a scraper driving a hidden browser." Taplio also says there is nothing to install, nothing to host, and no cookie or password shared.

In practice, the link to LinkedIn is her own Taplio account. She needs that account to be on a plan that includes API access and to have her LinkedIn connected to it. These statements about how the plugin operates are Taplio's own, made in its Claude marketplace listing.